`allowedEgressHosts`, the egress allowlist of Claude Desktop on third-party (3P), also governs the preview pane where Code sessions run on the device. The app enforces the list itself, even with the built-in browser off (before version 6.6395.0, only with it on). When a previewed page, such as one from a local development server, requests a script, font, image, frame, or data from a host other than `localhost` and the listed hosts, the request is blocked. Some connections opened by a page's scripts go unchecked, so enforce the limit at the firewall or proxy. An unset list, or one containing `*`, limits nothing there.